Which organization, workspace, user, and product a transcript belongs to can be read from the transcript response itself. When a Claude Enterprise organization calls the Claude Compliance API messages endpoint for a local session (one that ran on a user's machine), the reply reports `id`, `organization_uuid`, `workspace_id`, `user`, `product_surface`, `created_at`, `updated_at`, and `tags`. Two sibling fields sit beside that metadata: `data` for the messages and `next_page` for pagination. The object that holds the metadata is the `session` envelope, whose type is `compliance_local_session`.